**Q: I assumed the fundraising skill in the SuperMe Claude plugin is only relevant once you've decided to raise and need help with the mechanics. True?**

That's mistaken. The `fundraise` skill, as described in SuperMe's Claude marketplace listing, is meant for when the user asks whether, when or how to raise money, so the decision itself is in scope. One of the listed example questions, "should I raise now or wait", comes from someone who hasn't settled on timing. The other examples deal with size, structure and finding investors: "how much should we raise at seed", "SAFE or priced round" and "how do I find angels". The description notes that a casual question like any of these is enough for the skill to apply.